**The access ladder in Claude for Manufacturing's `custom-connector` skill**

Claude for Manufacturing, a plugin in the GitHub repository anthropics/claude-plugins-official, includes a skill named `custom-connector`. Its job is to get the plugin talking to a manufacturing system that has no vendor MCP, meaning no Model Context Protocol server supplied by the system's maker. Requests that call for it include "connect our ERP," "we use SAP," "can you reach our MES," "set up a connector for this system," and "our system isn't supported."

The skill starts from a claim about the industry. It says SAP and Infor have the largest installed base in manufacturing, and that neither has an official MCP for business data. It adds that a large share of what runs a mid-market plant is on-prem, a decade old, and has a SQL database but no API at all. In the skill's words: "That is not a failure case. It is the normal case".

Its method is an access ladder of seven tiers, also called rungs, tried in this order:

1. Vendor MCP
2. Community MCP
3. A scoped API wrapper
4. A read-only database view
5. A Zapier bridge
6. Screen automation, as a last resort
7. A scheduled export contract

The descent ends at the highest rung that actually works.

The top rung is checked before anything else. Vendors have often shipped an MCP server quietly, the skill says, without announcing it anywhere a customer would see. It calls this the most common good outcome and also the one most likely to be missed. Recognizing that such a server exists and walking an admin through turning it on is, by the skill's estimate, worth more than a week of wrapper code.